**What the Claude Security plugin's sample workflow skips**

The sample workflow for the GitHub Action of the Claude Security plugin, which runs the Claude Code plugin's beta pull request review, lets two kinds of pull request pass with no scan. Dependabot pull requests are the first kind. Draft pull requests from a branch of the user's own repository are the second, and they keep passing unscanned until they're marked ready for review.